Before adding anything new to Claude, a freelance translator likes to know exactly what it lets Claude do, and whether it could change anything on her behalf. She also works mostly in Portuguese and wonders what language the material will be in.

The Claude Academy connector, which links Claude to Anthropic's free learning site at academy.claude.com, gives Claude 4 tools, and all of them are read-only:

- `search_academy`
- `get_content`
- `list_content`
- `show_content`

Because they are read-only, these tools let Claude look up and present Claude Academy material rather than modify it. On her language question, the answer is that the connector's content is in English, so the courses and tutorials she reaches through it will be in English.